**Q: I've finished defining resources on my MCP server. Do they now just show up in my app, or is there more to build?**

There is more to build. Resources are data that a Model Context Protocol (MCP) server exposes for use in prompts, and defining them on the server is only one side of the work. Your MCP client still needs a way to request them and use what comes back.

The MCP client acts as a bridge between your application and the MCP server. It handles the communication with the server and the parsing of the returned data. In practice, you give the client a function, such as `read_resource` in a Python client, that takes the URI of a resource and returns its parsed contents for your application to include in prompts to Claude.